A developer who wants much of the functionality of an AI-powered code editor in a product of their own, along with close control over what Claude does to the file system, can get both from the Claude API. The feature that provides them is the text editor tool. Its schema is built into Claude, and the implementation that reads and changes files lives in the developer's application.